A newly hired analyst from a journalism background writes that a company "saw strong revenue growth this quarter," and his supervisor sends it back as too vague. He wants the house rules in one place.

The report checklist in Task 5 of the initiating-coverage skill (anthropics/financial-services) gives Claude six writing-quality items: lead with numbers rather than generic statements, use "vs." instead of "versus", quantify everything, give specific examples, keep a professional tone throughout, and leave no typos or grammatical errors. The skill's own examples of correct sentences include "Revenue increased 150% YoY to $250M in Q4 2024, driven by..." and "Gross margin of 65% vs. 60% in prior year". An unchecked item means the report is fixed before delivery.